Both creation and updates of Claude Managed Agents resources go through `ant apply`, a command of the `ant` CLI (2.18.0 or later). On the first run it asks, then creates. After any edit to the definition files, the identical command updates them.

```sh
ant apply agents/<name>.md environments/<name>.yaml
```

The command relies on `claude-lock.json`, which holds the resource IDs. Keep that file beside the definitions and commit both when working in a repo, because a run without it creates duplicates.